A single federation issuer, `https://accounts.google.com`, covers every Google Cloud surface in Workload Identity Federation (WIF) for the Claude API, so rules, not issuers, are what tell workloads apart. Four checks keep a rule tight. The service account's full numeric ID is compared exactly, never by `subject_prefix`. Its email address is required too. The audience equals what the workload requests from the metadata server. For Google Kubernetes Engine (GKE) with `format=full` tokens, the project is fixed by a `condition`. These settings scope the federation rule's `match` block, which should be as narrow as the use case allows.